**How do I name and describe tools so that tool search finds them?**

*We're merging several teams' tools into one catalog for the Claude API's tool search tool. The naming is inconsistent. What should we standardize?*

Start with prefixes. The tool search tool lets Claude search tool names, descriptions, argument names and argument descriptions, then load the matches. If you prefix names consistently by service or resource, for example `github_` and `slack_`, one search can match a whole group.

Next, make names and descriptions clear and descriptive. Include keywords that match how users describe their tasks, which may differ from your teams' internal vocabulary. Once the catalog is in use, monitor which tools Claude discovers and refine the descriptions based on what you see.